Every morning Leila signs in with AWS SSO, then works in Claude Code on her Linux laptop. She wants to start a vulnerability scan from her terminal and wonders whether that sign-in carries over.

It doesn't. The Claude Security plugin's `claude-security` command runs in a sandbox that supports three kinds of sign-in:

* A Claude Code login
* The active `gcloud` account
* A provider's access key, API key, or token supplied in environment variables

Other cloud sign-ins fall outside that list, including an AWS profile, AWS SSO, `az login`, and Application Default Credentials. Linux users who rely on one of them are directed to scan in a Claude Code session instead, so Leila runs the plugin there. A scan in a session needs no separate API key or provider setting.